**The "Without programmatic access" install path**

"Without programmatic access" names the manual install path for MCP tunnels on Claude Platform, currently a research preview. It serves hosts that lack an OIDC identity provider, such as a cloud VM metadata server or SPIFFE, since the recommended programmatic path requires one. Three tasks fall to the operator: getting the tunnel token from the Claude Console, generating a certificate authority (CA) and server certificate, and registering that CA in the Console. The host needs `openssl` 1.1.1 or later in addition to Docker and Docker Compose.